House style at a board-game publisher names every Helm release after its owning team, so the developer connecting the rules-lookup server to Claude Enterprise is about to call this one `games-connector`.

That name won't do. The release name for the Claude Enterprise MCP tunnel stack has to keep `mcp-tunnel` in it. With Helm 3.19 or later, `values.yaml` prepared and the certificates set up, the install looks like this:

```bash
helm install mcp-tunnel \
  oci://us-docker.pkg.dev/anthropic-public-registry/charts/tunnel:<chart-version>@<chart-digest> \
  -n mcp-tunnel \
  -f values.yaml &&
  kubectl -n mcp-tunnel rollout status deployment/mcp-tunnel
```

The version and digest placeholders take the values of the chart that the developer verified. The digest must not be empty, since Helm would then install whichever chart the registry serves. The `&&` runs the rollout check only after a successful install, and that `kubectl` command follows the deployment as its pods roll out.